**Our style guide has us rewrite third-party prompts in our own voice. Can I paraphrase the start of the recommended autonomy block for Claude Fable 5.1?**

Leave that part alone. The autonomy block is a system prompt addition that discourages Claude Fable 5.1 from ending its turn before a long task is complete, and much of its effect comes from the opening, where the model learns that nobody is watching. Keep this wording unchanged:

```text
You are operating autonomously. The user is not watching in real time and cannot answer questions mid-task, so asking 'Want me to…?' or 'Shall I…?' will block the work.
```

If your product requires certain confirmations, list them in an added sentence after the opening rather than rewording the opening itself.